The SuperBooks connector serves Claude two tools:

```
search_tools
execute_typescript
```

Claude reaches the bookkeeping operations of SuperBooks, software for freelancers and small teams, through this pair. Operations such as listing transactions, drafting an invoice, searching receipts, tracking time and pulling reports like profit & loss are all reached by way of `search_tools` and `execute_typescript`.